Why would the first label printed from a Claude API stream be `[text]` rather than `[thinking]`, when `display` was set to `"summarized"`? The request is not necessarily wrong. With a request such as `thinking={"type": "adaptive", "display": "summarized"}` on `claude-opus-5-6`, Claude is free to answer without thinking first, and the stream starts with answer text in that case. An interface that reserves space for a reasoning summary has to handle responses that have none, because the thinking block is optional when streaming thinking summaries.